**A checklist before agents do real work in offline sandboxes**

Verify that pings don't get through. Make sure sandbox pods have no access to cluster DNS. Go through the remaining limits described in the release archive's documentation. These steps are needed in self-hosted Claude Managed Agents on Kubernetes because blocking the internet leaves some exits open. One example is code that arrives with a key or token of its own for your server and saves data on it. All of this applies to the narrowest setting, `egress.mode: closed`.